**One consistent answer to a competitor question across teams**

When PMM, sales enablement and the field all get asked how the product compares with a rival, they should give matching answers. In Claude Cowork, the way to get there is to pass around one skill that already holds the company's positioning, the template for the sales deck and the columns of the Excel matrix. That shareable item is the custom skill you saved from your own comparison task, for example `/competitor-comparison`.